# Two businesses, two user profile setups: a side-by-side comparison

Consider two companies built on the Claude API. Northwind sells a drafting app to firms. Relay runs a gateway and sells API access to other companies. Both adopt user profiles, the records that let Anthropic attribute traffic to individual end customers.

| Question | Northwind (app) | Relay (gateway) |
| --- | --- | --- |
| What does the customer do? | Uses the product | Buys API access |
| Correct `access_type` | `application` | `passthrough` |
| Must it be sent? | No, it's the default when omitted | Yes, explicitly |
| Profiles for a 200-person customer | One | One |
| Profile for internal usage | Not needed | Not needed |

The access type is where they differ. If Relay forgets the field, its customer is recorded as `application`, since that is what omission produces.

Elsewhere the two setups match. A customer company is a single end customer, so each business sends that company's one ID on every request made for any person there. Both follow the same sequence: create the profile with `POST /v1/user_profiles`, hold on to the opaque `uprof_` ID, attach it to each of the customer's requests, and then confirm that those requests carry it.

Suppose both also send `name_hash` or `email_hash`. Each business computes these values itself with a function of its own choosing. The hashes show Anthropic which of that business's profiles have a name or email address in common. This only works if one function is applied to all of the business's profiles, with identical handling of case and whitespace.

One circumstance would change the plan for either company. Using Claude through a cloud platform means that the platform determines the organization holding the profiles and the way IDs are sent.